A process engineer is reading through the Claude for Manufacturing plugin in Anthropic's `claude-plugins-official` GitHub repository before her plant tries it. The plugin has twelve skills covering jobs such as quoting, diagnosing breakdowns and reporting the morning numbers, and she wants to know whether each one handles numbers its own way.

One shared file settles this: `plugins/claude-for-manufacturing/shared/computed-figures.md`, titled "Computed figures — a number is printed, never retyped." It opens with "Shared across the plugin. Every skill that reports a number follows this." A skill that states a count in a quote and a skill that states a ratio in a breakdown diagnosis are therefore told to follow the same rule, so she can read that one file to learn it. The plugin's README describes the project as a reference implementation that is not actively maintained or monitored.